Civic IQ can save a search as an alert and then email the user new results, either daily or weekly. Alerts are part of Civic IQ's paid plans and are not included in the free plan. Civic IQ is a Claude marketplace listing for companies that sell to US state and local government, and its tool list includes create_alert, list_alerts and delete_alert.